**Minimum switches for Agent SDK telemetry export**

You do not have to export everything from a Claude Agent SDK application. Metrics, log events, and traces (a beta signal) are switched on separately and use separate exporters, which means a deployment can send log events alone, or any other combination. Two conditions must hold before data flows to your OpenTelemetry collector: one or more exporters are chosen, and the environment variable `CLAUDE_CODE_ENABLE_TELEMETRY` is set to `1`.

```typescript
const otelEnv = {
  CLAUDE_CODE_ENABLE_TELEMETRY: "1",
  OTEL_LOGS_EXPORTER: "otlp",
};
```